GitLab sync lets an organization plugin marketplace in Claude (Team and Enterprise plans) pull its plugins from a repository hosted on gitlab.com or on a self-managed GitLab instance. The feature is in beta, and its scope is limited to plugin marketplace sync. It doesn't extend to Claude Code cloud sessions, which don't yet support GitLab repositories.